**Claude for Microsoft 365 Install: purpose and scope**

Claude for Microsoft 365 Install is a plugin listed in the Claude marketplace on claude.com. Its job is to provision direct cloud access for the Claude Office add-in. Four routes to that access are named in the listing: Vertex AI, Bedrock, Azure AI Foundry, or an LLM gateway.

The plugin's work falls into three parts. It generates the customized manifest for the add-in. It walks through Azure admin consent. It also writes per-user config, and the mechanism for that is Microsoft Graph extension attributes.

Admin consent has its own command. Running `/consent` provides Azure admin consent URLs, which serve for a one-time tenant approval. That approval covers two things: Entra SSO (single sign-on) and Outlook Graph access. The approval is given at the level of the tenant, while the config written through Graph extension attributes is specific to each user.

Six slash commands come with the plugin in total:

- `/access-policies`
- `/bootstrap`
- `/consent`
- `/debug`
- `/entra-app`
- `/export-data`

Five of the six carry a short description in the marketplace listing. The exception is `/entra-app`, which appears by name only.